**Claude Platform on AWS: on-demand compaction with a Mythos model?**

No Mythos model is listed for that platform. On-demand compaction lets your application send the `compaction` parameter and receive a summary block that replaces earlier messages. On Claude Platform on AWS it is in beta through the Messages API (beta `compact-2026-09-04`) for fourteen models.

The Fable models are Claude Fable 5.2, Fable 5.1, and Fable 5. From the Opus family you can use Claude Opus 5.6, Opus 5.5, Opus 5, Opus 4.8, Opus 4.7, and Opus 4.6. Sonnet support covers Claude Sonnet 5.6, Sonnet 5.5, Sonnet 5, and Sonnet 4.6. Claude Haiku 5.5 completes the list.